**Q: How do I make one input of my MCP tool optional so Claude can skip it? Is there a flag for that in the Python SDK?**

Give the parameter a default value. The MCP Python SDK works out required and optional inputs from the function signature. Take this one:

```python
async def find_available_rooms(
    day: date, hour: int, people: int = 1
) -> dict[str, Any]:
```

`day` and `hour` have no default, so the input schema, which lists what Claude can send, contains `"required": ["day", "hour"]` and Claude must always send both. `people: int = 1` appears as `{"type": "integer", "default": 1}` and stays out of the `required` array. Claude can leave `people` out, and it then defaults to 1.